**Q: Our team's plugin marketplace sits in a shared folder, and Claude Code now says it "is added but ignored" because of its location. Which locations does it object to?**

Claude Code looks at the marketplace's directory and at the local folder or file it was added from. It ignores the marketplace, and stops loading its plugins, when either one is on a network drive, has a `.` or `..` segment in its path, or couldn't be checked. The reason reads:

```text
Its location is on a network drive, has "." or ".." in its path, or couldn't be checked.
```

The same sentence can instead begin with `The folder or file it was added from`.

Re-add a folder- or file-based marketplace from a copy on this computer. To trust a network-drive folder instead, declare it under `extraKnownMarketplaces` in user or managed settings.